The skill-creator skill in Anthropic's claude-plugins-official repository uses the term "yellow flag" for two habits in skill writing: putting ALWAYS or NEVER in all caps, and using very rigid structures. When Claude notices itself doing either, the skill advises it, if possible, to reframe the instruction and explain the reasoning so that the model understands why the request is important. The skill describes this as "a more humane, powerful, and effective approach."